**Why a Claude Console organization has members and invites but no groups**

Both Claude Console and Claude Enterprise organizations can list members and send invites programmatically, yet only Claude Enterprise can manage groups or read custom roles. The difference comes from availability by organization type within a single API. Member and invite calls go to identical `/v1/organizations/` endpoints for both types, while the endpoints for groups and custom roles are offered to Claude Enterprise alone. All of them belong to the Admin API, so there is no second user management API to learn for Claude Enterprise.